**URL schemes in the SDK browser toolset**

The browser toolset, in beta in Anthropic's Python and TypeScript SDKs, doesn't check the scheme of a URL, the prefix such as `https:`. That duty belongs to your driver, the code that operates the browser for Claude. It must refuse every scheme you don't intend it to open, with `javascript:`, `view-source:`, `data:`, and `file:` as examples. For most drivers, `http` and `https` are the only schemes needed.